Halfway through moving Claude Desktop from a cloud provider to Claude Enterprise, an insurance company's leadership postpones the project. Aisha, the endpoint administrator, needs everyone back on the cloud provider.

To roll the migration back for all users, she restores the earlier configuration. That includes Claude Code's managed settings, which are separate from Claude Desktop's own and may have been edited for the move.

Her rollout let each user switch between the two at sign-in, so one more change is needed in the policy or profile: set `deploymentMode` to `3p` and `disableDeploymentModeChooser` to `true`. Claude then opens with the cloud provider for everyone.

The earlier work is still there, because the migration never changes or deletes the cloud provider app's data. Work done in Claude Enterprise remains in Claude Enterprise and won't appear on the cloud provider side.